A newly hired support engineer at an event-ticketing company follows an internal checklist that says to flag a customer as qualifying for Anthropic's safeguards program. The option named in the checklist doesn't appear when he signs in.

The option is **EFS eligible**, a control in the Claude Console for Enterprise Frontier Safeguards (EFS), which companies on Claude Platform can offer to their customers. When it is missing, there are two things to check. One concerns the person: he needs the Organization Admin role. The other concerns the company: his organization must have accepted the EFS terms.

A new hire may simply lack the role, in which case a colleague who has it can look for the control. If he does have the Organization Admin role, the terms are accepted, and **EFS eligible** still isn't there, the next step is to ask the company's Anthropic account team.